After selecting Claude Haiku 5.5 (`claude-haiku-5-5`), a developer who still wants quicker and cheaper responses has one main control to adjust. Its cheapest and fastest level is `low`. Even at that level, the `max_tokens` limit on the response should be set with space left for the model's thinking. The control is called effort, and a Messages API request made with the Python SDK sets it by passing this argument to `client.messages.create`:

```python
output_config={"effort": "low"}
```